An engineer at a recruiting firm is writing the route that users land on after approving Zoom access for an interview scheduler. She has to decide what to check first and how to answer a suspicious request.

In the OAuth callback example of the Zoom plugin, a partner-built Claude plugin in anthropics/knowledge-work-plugins, the `/callback` route reads `code` and `state` from `req.query`. It compares `state`, the random value guarding against Cross-Site Request Forgery (CSRF), with the copy saved as `req.session.oauthState`. A difference produces HTTP 403:

```javascript
app.get('/callback', async (req, res) => {
  const { code, state } = req.query;
  const sessionState = req.session.oauthState;

  if (state !== sessionState) {
    return res.status(403).send('Invalid state parameter - possible CSRF attack');
  }

  delete req.session.oauthState;
  const tokens = await exchangeCodeForToken(code);
  // ...
});
```

The authorization code is exchanged for tokens only when the two values match.